**Worked example: an office-move announcement under general-comms.md**

Suppose a user asks Claude to write a note telling staff that their team is moving to another floor. This walk-through applies the instructions in `skills/internal-comms/examples/general-comms.md`, a file in the internal-comms skill of Anthropic's anthropics/skills repository on GitHub. A skill is a folder of instructions, scripts, and resources that Claude loads for a specialized task. The scenario is illustrative.

**Does the guide apply?** A one-off move notice is not a 3P update, a newsletter, or an FAQ. Those are the three standard formats that the file names, and it exists for internal company messages that fall outside them.

**What gets settled first.** The file directs Claude to cover four points before writing. Claude is to ask who the target audience is, which here is the team being moved. It is to understand the purpose, which is getting everyone to the right desk on the right day. Tone needs clarifying among formal, casual, urgent, and informational, and this user picks informational. Any specific formatting requirements must also be confirmed, and the user wants a short message with no headings.

**How the draft is shaped.** Five general principles from the file then apply. Putting the most important information first means that the date and the new floor open the note. Active voice favors "Facilities will move your monitors" over "Monitors will be moved." Being clear and concise removes background that readers do not need. Including relevant links and references adds a pointer to the seating plan. Matching the company's communication style keeps the note consistent with how that company normally writes to its staff.